Adaptive thinking serves as the standard mode for agents in Claude Managed Agents. Under it, Claude determines for itself whether to think at all and how much thinking to do. The rule has one exception: Claude 4.5 models use extended thinking, where thinking runs against a fixed token budget that can't be changed. A developer doesn't switch adaptive thinking on for an agent, since Managed Agents applies the configuration and agents have no `thinking` field.